**Once my gateway has validated the Claude Tag token, can it work like a plain reverse proxy and pass the headers and path along to our backend?**

No. Never forward the Claude Tag token downstream. Replace the `Authorization` header with your own credential.

Treat the request's path as untrusted too, even when the token is valid. Add your credential only after checking two things:

- The exact address you're about to call still points at your own service.
- That service will read the address as a route the agent may use. The agent is Claude's identity in one Slack channel, named in the token.

If either check fails, don't attach your credential to the request.